**Q: Vol surfaces on LSEG's LFA MCP Server: what's available, and what about futures?**

There are two volatility surface tools, grouped under `~~volatility` in the LSEG Financial Analytics Plugin. For currencies, `fx_vol_surface` generates an FX volatility surface using the SABR model and returns it across tenors and delta strikes. For equity markets, `equity_vol_surface` gives the implied volatility surface. Futures are handled by that second tool, and the identifier depends on the instrument: equities and indices are specified via RIC, while futures are specified via RICROOT.